"Please only consult the manufacturer's website" sits in the prompt of a bicycle shop's repair-advice agent, as a stand-in for a real restriction. The developer also wants a second agent, which only formats work orders, to have no web lookups at all.

Claude Managed Agents (beta) handles both wishes in the agent toolset, the agent's tool configuration. For the repair agent, `web_search` and `web_fetch` can each be restricted with `allowed_domains`, naming the manufacturer's domain, or with `blocked_domains` to exclude particular sites. The restriction is per tool, so it is set on each one. For the formatting agent, `enabled: false` turns either tool off.

These controls work in both environment types, self-hosted included. That matters because self-hosted environments and `unrestricted` networking do not limit the two tools themselves; only `limited` networking extends its `allowed_hosts` list to them. Requests need `anthropic-beta: managed-agents-2026-04-01`.